An administrator at a publishing house wants editors to use Claude while sitting at their work machines, but not to reach into those machines from a phone, a browser elsewhere, or a task running on a schedule. In Claude Enterprise custom roles, the Computer access capability controls this. It lets members reach their computer's files, apps, and browser from scheduled tasks, Claude on the web, or Claude Mobile. It also applies to chats in the new unified Claude experience that connect to a user's computer.

He turns Computer access off under Remote sessions on the editors' role's Capabilities tab. Sessions run from Claude Desktop on that same computer aren't affected. Claude Code remote control is a separate capability and is also unaffected, so restricting it requires its own toggle.